Ordinary team members at Priya's company keep asking for coworkers to be added to the Claude organization. As office administrator she has been copying those asks into a spreadsheet by hand, and she suspects that the list is incomplete.

She can pull them from the Compliance API activity feed. The `end_user_invite_requested` activity is recorded when a non-admin member submits an invite request for a new organization member.

```
GET /v1/compliance/activities?activity_types[]=end_user_invite_requested
```

The address of the person to be invited is in `invitee_email`. The record also has an `actor`, plus optional `id`, `created_at`, `organization_id` and `organization_uuid` fields. Results are paginated, and a page can hold fewer than `limit` activities while `has_more` is `true`, so Priya keeps fetching pages until `has_more` is `false` to get the full list.